**`bash`, MCP and helper-run tools: time allowed per call**

`bash` calls get about 5 minutes in a Claude Managed Agents session, and async tools (beta) leave that limit and the others below in place.

| Call | Time limit |
| --- | --- |
| `bash` | About 5 minutes |
| MCP tool | About 4 minutes |
| MCP tool whose server keeps streaming its response | About 5 minutes |
| Other tools run by `EnvironmentWorker` or the session tool runner | 325 seconds, in the latest SDK version |
| Custom tool call answered by your code without either helper | None of its own |